**Inherited a scheduled agent from a coworker and I want to see how it's been doing, good and bad. Where do I start in Python?**

List its deployment runs, the records that a Claude Managed Agents scheduled deployment (beta) writes for each trigger attempt. This loop prints one line per attempt, showing the session ID when a session started and the error type otherwise:

```python
for run in client.beta.deployment_runs.list(
    deployment_id=deployment.id,
):
    print(run.created_at, run.session_id or run.error.type)
```

To dig into the bad ones, add `has_error=True`. The list then holds only runs with errors, so you can print both the type and the message:

```python
for run in client.beta.deployment_runs.list(
    deployment_id=deployment.id,
    has_error=True,
):
    print(run.created_at, run.error.type, run.error.message)
```